**Q: Where does the code physically execute when Claude runs commands under Claude Managed Agents? Do I get a say?**

You do, through the environment. In Claude Managed Agents (beta), an environment is the configuration that determines where sessions run, and a session is a running agent instance working on a task. Two options exist.

The first is a cloud sandbox managed by Anthropic. It is secure, comes with preinstalled packages and has network access. The second is a self-hosted sandbox, which lives on your own infrastructure.

Creating the environment is its own step, done after defining the agent (model, system prompt, tools, MCP servers and skills). When you launch a session, it references both the agent and the environment configuration.